An air cargo planner runs on a 1920×1200 display, and the application sends the model captures reduced to 1280×800. When asked where the pointer is, it reports raw display pixels, and it applies click positions unchanged. The two never agree.

The Claude API's computer use toolset (`computer_toolset_20260801`, supported on Claude Opus 5.5) uses one coordinate space: the pixels of the full-display screenshots that the application returns, with the origin at the top left. It covers `coordinate`, `start_coordinate`, `region` and the position reported by `cursor_position`.

Here the factor is 1.5. A click at `[400, 300]` must be scaled up to `[600, 450]` before it reaches the real display, and a pointer at that real spot is reported as `X=400, Y=300`. A `zoom` call changes none of this. Coordinates afterward still refer to the full screenshot, never to the zoomed image.